An MCPB server is a local stdio MCP server packaged with its runtime so that users can install it without Node or Python. According to the security reference of Anthropic's `build-mcpb` skill, in the `mcp-server-dev` plugin, its process runs with the user's full privileges. It can read any file the user can read, spawn any process and reach any network endpoint. Since the platform adds no sandbox around it, the reference concludes: "Your tool handlers are the only defense."